**Q: My project isn't a git repository, but I have a hook that creates worktrees. My understanding is that `/batch` in Claude Code can now work with that. Is that so?**

Yes, provided the hook is a WorktreeCreate hook that supplies the agent worktrees, meaning the working copies that agents operate in. Claude Code 2.1.281 improved the `/batch` command to run where a WorktreeCreate hook provides those worktrees. Before this change, `/batch` ran only inside a git repository. From 2.1.281 on, a git repository still works, and a location where a WorktreeCreate hook provides the agent worktrees works too.